On a fitness-coaching platform, the finance manager has been asked to invite a few gyms to try paying for their own Claude usage, and then to take the feature public. She handles invoices for the company's organization but is not an administrator of it.

Both jobs fall under testing and publishing a Linked billing app, a beta capability of Claude Platform in which customers link their organizations to your app and get charged for the requests you bill to them. Two prerequisites cover both managing test users and publishing: you need the Admin role in your organization, and the app must already be set up for Linked billing. So the work goes to someone who holds the Admin role, or she gains that role first, and the engineers confirm the app's Linked billing setup is done before anyone names testers.